**How to propose a change to the MCP Skills extension**

These steps apply to the official Skills extension of the Model Context Protocol (MCP), which is maintained by the Skills Over MCP Working Group (WG).

1. **Name the extension exactly.** Its identifier is `io.modelcontextprotocol/skills`, and it lives in the GitHub repository modelcontextprotocol/ext-skills.

2. **Read the decision log.** Changes to the extension are tracked in `docs/decisions.md` in that repository, so it shows what has already been changed.

3. **Decide whether the core protocol is involved.** A related change to core MCP is proposed through the SEP process, the route of numbered proposals such as SEP-2640.

4. **Work out who has to agree.** The level of authority depends on the type of decision:
   - Technical design within the group's scope is decided by WG consensus.
   - An additive spec change needs WG consensus and then Core Maintainer approval.
   - A breaking or fundamental spec change needs WG consensus, then Core Maintainer approval plus wider review.

5. **Expect the WG Leads to manage the queue.** The Leads act autonomously on how proposals are prioritized within the group and on meeting logistics and scheduling. They can also triage and close in-scope SEPs on their own authority, provided that they document the rationale.

6. **Check that the idea fits the existing scope.** Expanding the group's scope requires Core Maintainer approval, which the Leads' autonomous powers do not cover.

Becoming a WG Member follows its own rule: new Members are approved by WG Member sponsors.